**Do I need to touch Advanced > Transport when adding a custom connector in Claude? My server URL ends in `/sse`.**

Leave it alone unless the server's documentation says to change it. That rule applies whenever Claude's **Add custom connector** dialog has an **Advanced > Transport** setting; the dialog has more than one form, so check whether yours shows it.

Your URL already settles the question. When the address of a remote Model Context Protocol (MCP) server ends in `/sse`, that ending selects the older SSE transport. Enter the server's HTTPS address and change **Transport** only if the server's own documentation directs you to.